A sports-statistics site expects bursts of agent jobs on match days and wants them executed on its own machines. The developer drafts a configuration with a machine count, a pool name and firewall rules, then searches for the fields that accept them.

Claude Managed Agents has no such fields for a self-hosted environment, the type in which tools execute on infrastructure that the developer controls. In the Python SDK, the call is in the beta namespace:

```python
import anthropic

client = anthropic.Anthropic()

environment = client.beta.environments.create(
    name="self-hosted", config={"type": "self_hosted"}
)
```

`{"type": "self_hosted"}` is the whole config. Pool, capacity and networking sub-fields don't exist, because those matters are handled on the developer's side. Match-day scaling and firewall rules go into the site's own infrastructure setup, and the resulting `env_...` ID is what sessions reference.